**When a response in a tool loop starts with a tool call**

An agent on the Claude API may receive a response that contains a tool call and no reasoning ahead of it. One illustrative case, on `claude-opus-5-6`: after a follow-up question about product MUG-9, the first response is just a `tool_use` block, and thinking appears only after the tool result comes back. Two practices absorb this without special handling. Check `block.type` on every content block, and append all of `response.content` to the history, whatever it holds. The variation comes with adaptive thinking (`"type": "adaptive"`), where Claude can skip thinking when the next step is obvious.